If a competitor starts recruiting ML engineers, its hiring points to where its strategy is heading. Reviews written by customers offer a different view, showing what actual users like and dislike without marketing in between. For these reasons job postings are described as underrated intelligence and reviews as "gold" in competitive-brief, the skill for competitor analysis in Anthropic's product-management plugin.